Suppose you have a custom script, or a tool that needs direct access to your system, and you want Claude Code to use it through the Model Context Protocol (MCP). The fitting choice is a server that runs on your machine as a local process instead of one reached at a URL. Claude Code calls this a stdio server, and you add one by giving `claude mcp add` the command that starts it:

```bash
claude mcp add --transport stdio myserver -- npx <MCP_SERVER_PACKAGE>
```